Per-command timeouts for hooks, which are optional, arrived in Claude Code together with a `hook_event_name` entry in hook input and the division of Stop hook triggering into separate Stop and SubagentStop hooks. The release carrying those three changes was 1.0.41. The set of hooks in Claude Code grew again afterward, when a PreCompact hook was added in version 1.0.48.